To get a demo working, Nadia wrote her Anthropic key directly into the container image for her document-summarizing agent. Now the agent is going to production, and she needs a proper way to give it model access.

With the Claude Agent SDK, the `claude` subprocess that the SDK spawns reads `ANTHROPIC_API_KEY` from its environment. That gives Nadia her first option: supply the variable from her secret manager so the value reaches the subprocess's environment without being baked into the image.

The second option keeps the key away from the container. She sets `ANTHROPIC_BASE_URL` to the address of a proxy, so model calls are routed through it, and the proxy injects the key outside the container. Either approach handles authentication to the Anthropic API. Authenticating her own users and protecting tool credentials are separate hosting concerns with their own solutions.